To have a script, shell alias or automated job bring up a new terminal window with Claude Code running and a prompt already typed in, hand a URL to whichever command the operating system uses to open URLs. That is `open` on macOS, `xdg-open` on most Linux desktops, and `Start-Process` in PowerShell or `start` in `cmd.exe` on Windows. The URL to pass is a `claude-cli://` deep link, and the approach works only after Claude Code has registered its handler on that computer.